**When payroll jumps and cash is tight**

Marcus owns a roofing business. Payroll feels heavier this period, and he is worried that the account might not cover it. He wants two answers: why it changed and whether the money is there.

The payroll-prep skill in Anthropic's small-business plugin tells Claude to compare the run against the prior period and explain any move over 10%. In the skill's words, "A payroll that jumped USD 4,000 has a reason," and the owner should hear it from the skill instead of finding it in the bank balance.

The second answer depends on the data. If cash data is available, Claude says whether the run clears. If it isn't available, Claude says so plainly and does not imply that the run is fine. Without cash data, Marcus gets the explanation for the jump and a clear statement that coverage is unconfirmed.